# Support reply: making a repository read-only for Claude in a Claude Tag Bundle

**Request:** "Our team wants Claude to keep reading `acme/api` from Slack but stop writing to it. Our Claude Tag Bundle has it under write access. Should the pipeline add it to the read-only list now and clean up the other list afterward?"

**Reply:** Do both parts at once. A Claude Tag Bundle keeps two lists of GitHub repositories, one for write access (which includes reading) and one for read-only access, and they apply wherever the Bundle is attached in Slack. The lists can't overlap, so a move is a single request that carries both.

Assuming that the write access list is `acme-labs/*`, `acme/api` and `acme/web`, and the read-only list is `acme/docs`, the Python SDK call to the Claude Tag API (beta, for Claude Enterprise organizations only) is:

```python
client = anthropic.Anthropic()

result = client.beta.organization.claude_tag.bundles.repositories.update(
    "capp_011CZkZjLP1cWxj5EtMmdgbq",
    repositories=["acme-labs/*", "acme/web"],
    read_only_repositories=["acme/api", "acme/docs"],
)

for repository in result.read_only_repositories:
    print(repository)
```

Keep `acme/docs` in the second argument. Each list you send replaces the stored one, so leaving it out would remove it.

Your wildcard, `acme-labs/*`, belongs to a different owner and doesn't cover `acme/api`, so it can stay. Had an `owner/*` entry covered the repository, you would need to replace that entry too.

After this request, this Bundle no longer grants writes to `acme/api`. That doesn't settle the matter for every channel: Claude can still write to the repository in any channel where another Bundle grants write access to it, so review those Bundles as well.